**Q: For the phonics exit ticket from `k12-lesson-plan-creation`, the dictation words get printed on the child's sheet along with the reading words, don't they?**

They don't. In K–2 phonics/decoding lessons, the skill has the teacher speak the dictation words, and they are never printed on the child's ticket. The ticket has the child read 3–4 target-pattern words aloud to the teacher, including one contrast word, such as a short-a word among a_e words. Other word work on the student page is set in big type that a child points to and reads, never as paragraph runs of words; in the Word path that means a `display: "large"` table. Word lists contain only the target pattern plus graphemes (letters or letter groups spelling a sound) already taught.